**Code review: token Secrets for a Helm MCP tunnel install named `tunnel-east`**

A teammate is fixing a wrong tunnel ID on a Claude Enterprise MCP tunnel and proposes these lines for the two tokens that an Owner supplied:

```bash
printf %s "$TOKEN" | kubectl -n mcp-tunnel create secret generic tunnel-connect --from-file=token=/dev/stdin
printf %s "$TOKEN" | kubectl -n mcp-tunnel create secret generic tunnel-setup --from-file=token=/dev/stdin
```

**Name.** The standard Helm commands assume `values.yaml` and the name `mcp-tunnel`. This install is called `tunnel-east`, so that name replaces `mcp-tunnel` in every step and command. Argo CD and `kubectl apply` installs, Kustomize included, use the same Helm instructions wherever their tool has none of its own.

**Connect token.** Write down the current value of `tunnel.connectTokenSecret` first. The new token goes into a new, timestamped Secret under the key `connect-token`:

```bash
(
  printf 'Connect token: '; read -rs TOKEN; echo
  [ -n "$TOKEN" ] && printf %s "$TOKEN" |
    kubectl -n tunnel-east create secret generic "tunnel-connect-$(date +%Y%m%d%H%M)" \
      --from-file=connect-token=/dev/stdin
)
```

The proposal also omits the follow-up: `tunnel.connectTokenSecret` must be set to the name that `kubectl` prints.

**Setup token.** This one is needed because setup created the install's certificate authority. The Secret keeps the name `tunnel-setup`, any old copy is deleted first, and the key is `setup-token`:

```bash
kubectl -n tunnel-east delete secret tunnel-setup --ignore-not-found
(
  printf 'Setup token: '; read -rs TOKEN; echo
  [ -n "$TOKEN" ] && printf %s "$TOKEN" |
    kubectl -n tunnel-east create secret generic tunnel-setup \
      --from-file=setup-token=/dev/stdin
)
```

Expect the output `secret/tunnel-setup created`. The proposal piped one variable into both Secrets, while the revised blocks prompt separately for each token. On a research preview tunnel, these steps apply only on release 3.0.0 or later.